Whether refusal of unsandboxed hosts works through a launcher in a Claude Desktop SSH session depends on the launcher. One named in `processWrapper` in the host's managed settings carries `refuse` from `sshHostSandboxUnavailable` through, provided it passes its arguments on, those settings set `parentSettingsBehavior` to `"merge"`, and neither server-managed nor gateway settings apply. One that finds Claude Code on its own receives none of the policy's sandbox settings, merge or not, when `claudeCodeProcessWrapperEnabled` is on. Deploying Claude Code's own Bash sandboxing policy is the only way to require a sandbox there.